**ID arguments of `WorkloadIdentityCredentials`**

`WorkloadIdentityCredentials` in the Anthropic Python SDK accepts four IDs next to `identity_token_provider`: `federation_rule_id`, `organization_id`, `service_account_id` and `workspace_id`. The EKS example for Workload Identity Federation reads the first three with `os.environ[...]` and the workspace with `os.environ.get(...)`. Claude API requests then go through `client.messages.create` as usual.

```python
import os
import anthropic
from anthropic import IdentityTokenFile, WorkloadIdentityCredentials

client = anthropic.Anthropic(
    credentials=WorkloadIdentityCredentials(
        identity_token_provider=IdentityTokenFile(os.environ["ANTHROPIC_IDENTITY_TOKEN_FILE"]),
        federation_rule_id=os.environ["ANTHROPIC_FEDERATION_RULE_ID"],
        organization_id=os.environ["ANTHROPIC_ORGANIZATION_ID"],
        service_account_id=os.environ["ANTHROPIC_SERVICE_ACCOUNT_ID"],
        workspace_id=os.environ.get("ANTHROPIC_WORKSPACE_ID"),
    ),
)

message = client.messages.create(
    model="claude-opus-5-6",
    max_tokens=1024,
    messages=[{"role": "user", "content": "Hello from EKS"}],
)
```